**Two choices in the message box**

Oliver does quality testing for a team that ships an MCP App, an app whose UI renders inside Claude. His test plan says to check whether the app can open in the side panel next to the conversation, using the right kind of conversation. He doesn't know whether his account qualifies.

The check calls for a conversation that has the unified Claude experience, which combines chat and Cowork. The message box gives the answer: if it offers a choice of **Chat** or **Cowork**, the account doesn't have the unified experience.

Oliver's message box shows both choices, so he passes the test to a colleague whose account has it. The colleague reloads Claude on the web or the main Claude Desktop window, opens an app view that supports `fullscreen`, and looks for the expand button above it.